The `cold-start-interview` skill of the `product-legal` plugin, in Anthropic's anthropics/claude-for-legal repository, sets strict rules for how Claude reports integration status when probing connectors. A ✓ is allowed only when an MCP tool call actually succeeded. A connector that is configured but untested is marked ⚪, with a one-line how-to for confirming it. Reporting ✓ based on `.mcp.json` declarations alone is forbidden, because that "misleads users into thinking something is wired up when it isn't."